**If the Claude Console only asks for three scopes anyway, why not mark it Trusted and move on? This is for Claude Models on Google Cloud (Anthropic managed).**

**Trusted** doesn't hold the app to those scopes. The Claude Console requests only `openid`, `email` and `https://www.googleapis.com/auth/claude.api`, but choosing **Trusted** under **Access to Google data** in the Google Admin console lets the app access all Google services, both restricted and unrestricted. Pick it only when you can't use either of the other two options. **Specific Google data** limits the app to the scopes that you specify. **Limited** lets it access only unrestricted Google services, and it's the one to choose if your organization doesn't restrict any Google services.